**Q: In Confluence's query language, `~` is the contains match and I can sort with `ORDER BY` like in SQL. Have I got that right?**

Yes on both counts. In CQL (Confluence Query Language), `~` is the contains or fuzzy operator, and results are sorted with `ORDER BY <field> [ASC|DESC]`.

The full operator list in the confluence plugin's API reference, from Anthropic's claude-tag-plugins repository, is `=`, `!=`, `~`, `!~`, `>`, `>=`, `<`, `<=`, `IN` and `NOT IN`. Conditions are combined with `AND`, `OR`, `NOT` and parentheses.

This example from the reference uses a `~` match and a descending sort:

```
type = page AND title ~ "onboard*" ORDER BY lastmodified DESC
```

It finds pages whose titles match `onboard*`, with the most recently modified first.